**How to Sequence a Zoom Meeting SDK Integration on macOS**

These steps come from the Meeting SDK macOS Guide, part of the partner-built Zoom plugin for Claude in Anthropic's knowledge-work-plugins GitHub repository. The guide deals with Zoom Meeting SDK (software development kit) integration on macOS: default and custom UI (user interface), auth, join/start, and in-meeting feature controllers. Its practical guidance has three numbered steps.

**Step 1: Stabilize the default UI flow.** The guide's wording is "Get stable default UI flow first." Both default and custom UI are in scope, but the default one is the starting point, and the goal for this step is a flow that is stable.

**Step 2: Add to it in increments.** With the default flow stable, the advice is to "Add custom UI and advanced controls incrementally." Custom UI and advanced controls are therefore second-stage work, brought in piece by piece rather than all at once.

**Step 3: Recheck three feature paths whenever the SDK changes.** The last instruction reads "Validate immersive/share/annotation feature paths after each SDK upgrade." The three paths to check are:

- immersive
- share
- annotation

The first two steps set the order in which an integration is built. The third works differently, because it is tied to an event that repeats: every upgrade of the macOS Meeting SDK calls for another validation of those three paths, not only the first upgrade.